Before migration, a Python Messages API call on Claude Sonnet 5.5 ran with thinking off using these arguments:

```python
model="claude-sonnet-5-5",
max_tokens=4096,
thinking={"type": "between_tools"},
output_config={"effort": "high"},
```

The version for Claude Sonnet 5.6 uses these instead:

```python
model="claude-sonnet-5-6",
max_tokens=20000,
thinking={"type": "adaptive"},
output_config={"effort": "low"},
```

The comparison shows three of the four steps for code that ran without thinking: a higher token limit, `low` effort as the starting point, and adaptive thinking, which can also be had by dropping the field. The fourth step sits outside the request: the code must handle thinking blocks in responses.